Asking Claude about a PNG stored with the Claude Files API takes two calls in Python. The first uploads a `(filename, content, content_type)` tuple, with `"image/png"` as the type, and returns an object with an `id`. The second is a Messages API request whose content pairs your question with a block of type `"image"` pointing at that ID. Use SDK 0.124.0 or later and send no beta header; Amazon Bedrock and Google Vertex AI do not offer the Files API.

```python
import anthropic

client = anthropic.Anthropic()

image_file = client.files.upload(file=("photo.png", open("photo.png", "rb"), "image/png"))
content = [
    {"type": "text", "text": "Describe this photo."},
    {"type": "image", "source": {"type": "file", "file_id": image_file.id}},
]
response = client.messages.create(
    model="claude-opus-5-6",
    max_tokens=16000,
    messages=[{"role": "user", "content": content}],
)
```